`delivery.url` is the callback address to which an MCP server POSTs webhook events under SEP-3415, the MCP Events extension (Final, created 2026-10-05). It has to use `https`. The requirement does not extend to end-to-end TLS: intermediaries MAY terminate TLS on the way to the receiver. Verification is unaffected, because the HMAC signature covers the raw body and the timestamp, and no step of the verification path relies on an unbroken TLS connection.